**Two big projects, each fine alone, fail together**

*Filtering remote sessions by either project works. Passing both gives a 400. Is there a size cap?*

Yes. On the Claude Enterprise Compliance API remote session list (`GET /v1/compliance/apps/sessions/remote`), the projects named in `project_ids[]` may hold at most 5,000 sessions combined. Two projects that each fit can exceed that together, so request them separately.

Check the filter's other rules too. It takes 1–10 project IDs, and only IDs of projects in the new projects experience, which List projects marks with `is_coordinated` set to `true`. It can't be combined with `user_ids[]`, and the request must cover exactly one organization. Breaking any of these rules returns a 400.